The sector-overview skill in Anthropic's anthropics/financial-services repository profiles the top 5-10 players in its Competitive Landscape step. A table gives each company's revenue, growth, EBITDA margin (earnings before interest, taxes, depreciation and amortization relative to revenue), market share and key differentiator. Every company also receives a brief profile: a 2-3 sentence business description, strategic positioning and moat (its durable advantage), recent developments in earnings, M&A and product launches, and a valuation snapshot. The snapshot uses P/E (price to earnings), EV/EBITDA and EV/Revenue, where EV is enterprise value.